**Tool name collisions and overly generic schemas**

A tool name collision means that a name appears more than once in the list of tools sent to the Claude API. An overly generic schema describes a tool's input too loosely to show its purpose. Either one is a likely reason that Claude never calls a tool you defined. Scan the tool list for duplicate names, and add `input_examples`, which are sample inputs for the tool, so that the intended use becomes concrete.